To tell one mid-stream failure from another in a Claude SDK, code reads `error.type` from the event that reported it. The error class does not help here, because the response already came back as a 200, so neither a status class nor a code class is ever assigned. The event concerned is the stream's `error` event, and the guidance comes from the shared SDK rules in the CLAUDE.md file of the anthropic-sdk-typescript repository.